**Q: I just inherited a legacy codebase and installed Anthropic's code-modernization plugin for Claude Code. Which command tells me what I've actually got on my hands?**

Use `/code-modernization:modernize-assess`. Its stated purpose is to answer "What am I dealing with?" It produces an inventory of the code, a view of its complexity, findings on technical debt and security, and a recommended modernization pattern.

The command accepts two argument shapes:

```
/code-modernization:modernize-assess <system> [--show-secrets]
/code-modernization:modernize-assess --portfolio <parent-dir>
```

The first form assesses one named system, and `--show-secrets` is an optional flag. The second form takes a parent directory and surveys the systems inside it. For a single inherited codebase, the first form is the one to type.